**Q: I'm new to Claude for Teachers, and I figure I'll be quizzed on every detail, like lesson length and framework, before I get an English lesson plan. Is that how it works?**

No. The `k12-lesson-plan-creation` skill tells Claude to ask only when key information for an ELA lesson is missing, in this priority order: (1) grade level, (2) topic or text, (3) lesson type for K–2 if the standard doesn't clarify it, and (4) state if it can't be inferred. Claude is to infer everything else. Three defaults apply silently: a length of 45–60 minutes (45 minutes for K–2), universal access design, and the CCSS standards framework. If Claude detects a state in the conversation, that state's framework overrides CCSS.